# Review notes on a launch mockup for a Claude Managed Agents integration

**Product:** Quillon, an existing documentation agent that now runs on Claude Managed Agents (beta). These notes compare the mockup with Anthropic's branding rules for partners that reference Claude.

**Screen 1, hero headline: "Quillon Powered by Claude".** Approved. Quillon is our established agent name, and "{YourAgentName} Powered by Claude" is the allowed form for a partner in that position.

**Screen 2, welcome panel.** Changes needed. The panel reuses Claude Code-branded ASCII art as a decorative header. That art is not allowed, and redrawing it as a close imitation would not help, because visual elements that mimic Claude Code are excluded too. Replace it with Quillon's logo.

**Screen 3, settings dropdown: "Claude Code Agent".** Changes needed. This name is on the not-allowed list, as is "Claude Cowork Agent". For a dropdown, the preferred label is "Claude Agent".

**Screen 4, overall look.** Discuss. Our colors and wordmark have almost disappeared from this screen, and a visitor could take it for something Anthropic ships. The product should maintain our own branding and should not appear to be Claude Code, Claude Cowork, or any other Anthropic product. Bring back the Quillon header and palette.

**Open item.** The design team asked whether the revised screen 4 is distinct enough. Anthropic's sales team handles branding compliance questions, so send the revised mockup question through https://www.anthropic.com/contact-sales before launch.